A language-tutoring app has weeks-long conversations that began on Claude Opus 5. The team wants to move them to Claude Fable 5.1 and has drafted a script that removes the old reasoning from each stored history first.

That script is unnecessary. On the Claude API, a `thinking` block holds the model's reasoning and is replayed in later requests. Claude Fable 5.1 reads thinking blocks produced by Claude Opus 5 and by Claude Fable 5, among other earlier models, so this upgrade requires no action on the history.

The team changes the request's `model` field to `claude-fable-5-1` and sends `messages` as stored. The older blocks are kept and fed to the model, they count toward input tokens, and the response's `input_transformations` list, where dropped blocks are reported, is `[]`.